The spec for a brewery's batch-log helper fits on an index card: which Claude model, what tone, built-in tools yes, web lookups no. The developer would like the code to be about as compact.

A Claude Managed Agents agent bundles those three things: a model, a system prompt and tools. With the Anthropic Terraform provider (beta), it is one `anthropic_beta_agent` resource:

```hcl
resource "anthropic_beta_agent" "assistant" {
  name = "batch-log-helper"

  model = {
    id = "claude-opus-5-6"
  }

  system = "You are a concise, careful assistant."

  tools = [
    {
      agent_toolset_20260401 = {
        configs = [
          { web_search = { enabled = false } },
          { web_fetch = { enabled = false } },
        ]
      }
    },
  ]
}
```

The entry keyed `agent_toolset_20260401` supplies the built-in toolset. Its `configs` list adjusts single tools, and `enabled = false` switches one off. The brewery's organization needs access to Claude Managed Agents.